Some laptops at Oluwaseun's agency haven't updated Claude Code in a while, and he worries that old installs slip past the company login he plans to require for his Enterprise Admin Console settings. Certain earlier versions do ignore `enforceAnthropicSignIn`, the managed setting that requires the organization sign-in.

The managed setting `requiredMinimumVersion` handles this by blocking earlier versions, including those:

```json
"requiredMinimumVersion": "2.1.336"
```

Order matters in the rollout. Developers on Claude Code's `stable` release channel can't start Claude Code until that channel reaches the version he names, so he moves them to the `latest` channel before deploying the key. He also leaves the key off computers that run Claude Desktop on the organization's provider, where it can stop Claude Desktop's sessions from starting.